A developer who wants to control how the Claude API summarizes a conversation takes over the whole prompt, with none of the server's wording left underneath. That custom prompt should itself tell the summarizer to answer in text alone and to call no tool. It is supplied as `instructions` for on-demand compaction, the `compact-2026-09-04` beta, where a blank value counts the same as not sending one.